`~~ITSM` is the placeholder for the service management category in the Operations plugin of Anthropic's knowledge-work-plugins repository. The plugin includes one MCP server for this category, ServiceNow. Its connector table names three other options: Zendesk, Freshservice and Jira Service Management. The placeholder refers to whichever service management tool the user has connected.